**Q: I'd like my app to save an unfinished email in Zoom Mail, let someone edit it later and then send it. Which calls cover that whole flow?**

The six draft operations of the Zoom Mail API cover it. The Mail reference in the partner-built Zoom plugin for Claude (Anthropic's knowledge-work-plugins repository) lists them with these operation IDs:

```
GET    /emails/mailboxes/{email}/drafts            list_draft_emails
POST   /emails/mailboxes/{email}/drafts            create_draft_email
POST   /emails/mailboxes/{email}/drafts/send       send_draft_email
GET    /emails/mailboxes/{email}/drafts/{draftId}  get_draft_email
PUT    /emails/mailboxes/{email}/drafts/{draftId}  update_draft_email
DELETE /emails/mailboxes/{email}/drafts/{draftId}  delete_draft_email
```

Create the draft with POST on `/drafts`, fetch it with GET and update it with PUT on `/drafts/{draftId}`, then send it with POST on `/drafts/send`. Note that the send path has no `{draftId}` segment. DELETE on `/drafts/{draftId}` removes an existing draft, and GET on `/drafts` lists the emails in the draft folder.